An account timeline in a freight-quote assistant needs two things per shipping broker: the date the broker's Claude link ended, and the links on record. The team started building its own event log and found gaps.

Claude Platform OAuth (beta) returns both in the response to `GET /v1/user_profiles/{id}`, called with the app's client ID in `oauth_app_id` and the `user-profiles-search-2026-08-30` beta header.

For a profile whose `connection_status.type` is `disconnected`, `last_revoked_at` gives the time the last connection ended. A connection is the record that ties the broker's Claude organization to its user profile.

For any status, `oauth_connections.data` lists the profile's connections to the app. The list holds at most 100 entries, and `truncated` is set when it might be incomplete. The timeline should check `truncated` before presenting the list as the full history.